A treasurer at a mid-sized manufacturer is preparing a board note on a large customer's creditworthiness. He wants the customer's rating, its financial figures, the reasons behind the rating, recent research, and information on its deals, and he would rather ask for these while drafting with an AI assistant than switch between windows.

The Fitch Solutions plugin in the Claude marketplace is described as covering those five things. Its listing says users can query ratings, financials, key rating drivers, research, and deal insights directly inside their AI workflows. Key rating drivers are the factors behind a rating, which is the part his board is most likely to ask about. The listing closes with the line "Fitch intelligence, where you work." To use it, he would select "Add to Claude" on the Fitch Solutions listing.